**Could someone paste a complete image block with resize rejection turned on? First week with the Claude API.**

*I guessed that it goes beside `media_type` and `data`, since those describe the picture.*

It goes one level up. In a Claude Messages request the image content block has `type`, `source` and the optional `transformations` as sibling keys. The `source` object carries the image data, and `transformations` stays outside it:

```json
{
  "type": "image",
  "source": { "type": "base64", "media_type": "image/png", "data": "..." },
  "transformations": { "oversized_image": "error" }
}
```

Replace `"..."` with your base64-encoded PNG. With `"error"` set, the API rejects the request if this image would need resizing to fit the model's limits. Omitting `transformations` gives the default, `"downsize"`, which resizes automatically.